Claude Mythos, an Anthropic model, was in use at KPMG for cybersecurity work, according to Todd Lohr, KPMG US Vice Chair and Head of Client Technology & Innovation. In an interview published by Anthropic on November 23, 2026, Lohr said KPMG was using Claude Mythos "to look at vulnerabilities across the enterprise," and then using AI to quickly patch and secure the enterprise against them. He also said the firm had built frontier AI cybersecurity services.